**My `aws sts get-web-identity-token` command works for Claude. How do the flags translate to boto3?**

*I tested from the shell and now need the Python equivalent.*

The values stay the same, and only the spelling changes. Anthropic's example request for a Claude API identity token uses these settings in both tools:

| Setting | AWS CLI | boto3 |
|---|---|---|
| Region | `--region us-east-1` | `region_name="us-east-1"` on the client |
| Audience | `--audience "https://api.anthropic.com"` | `Audience=["https://api.anthropic.com"]` |
| Algorithm | `--signing-algorithm RS256` | `SigningAlgorithm="RS256"` |
| Duration | `--duration-seconds 300` | `DurationSeconds=300` |

```python
import boto3

sts = boto3.client("sts", region_name="us-east-1")
resp = sts.get_web_identity_token(
    Audience=["https://api.anthropic.com"],
    SigningAlgorithm="RS256",
    DurationSeconds=300,
)
jwt = resp["WebIdentityToken"]
```

In boto3 the audience is a list, and the region belongs to the client, not to the call. The CLI's `--query WebIdentityToken` corresponds to reading `resp["WebIdentityToken"]`.